**No compaction block came back. Is the conversation stuck?**

*First time using this, and I got an empty response from the summarize call. Do I have to abandon the session, or can I retry somehow?*

The session can go on. When an on-demand compaction request on the Claude API (beta `compact-2026-09-04`) returns no `compaction` block, you can either resend or proceed without a summary.

For a resend, let `stop_reason` guide the change. `max_tokens` means the summary was cut off, so allow more room; 16,000 or more is the recommended setting. `model_context_window_exceeded` means the summarization prompt didn't fit, so send fewer messages. The shorter list still has to be exactly the `messages` of a request you already sent, such as an earlier one.

Otherwise, continue taking turns against the full history.